**Identity rules for continuing a message thread**

A message thread (beta) is a conversation that the Claude Messages API stores briefly for the caller that created it. A continue request from another organization, workspace, user or service account is one cause of the 404 error code `thread_not_found`. To avoid it, send every request of the thread with the same API key and in the same workspace. On Claude Platform on AWS, keep to the same IAM role or user from the first request to the last.